To check whether a prompt is clear enough for a current Claude model such as Claude Haiku 4.5 or Claude 4.6 and later, hand it to a coworker who knows little about the task. Have that person try to carry out the instructions. Confusion on their part predicts confusion for the model. Anthropic calls this check the key test under its prompting principle "Be clear and direct".